Grace is adding a cache to an agent runtime. One development server reports a lifetime of zero for its self-description, and her code reads zero as "never expires", so newly added capabilities do not show up.

That reading is backwards. In Model Context Protocol (MCP) version 2026-07-28, `ttlMs` in the `DiscoverResult` of a `server/discover` request is the server's caching hint in milliseconds, and it has two cases. If it is 0, the response SHOULD be considered immediately stale, and the client MAY re-fetch every time the result is needed. If it is positive, the client SHOULD consider the result fresh for that many milliseconds after receiving the response. Grace records the arrival time and checks freshness in TypeScript:

```ts
const isFresh = result.ttlMs > 0 && Date.now() - receivedAt < result.ttlMs;
```